**What's actually in the anthropics/agent-sdk-workshop repo?**

It holds hands-on workshop materials for the Claude Agent SDK, the Python one published as claude-agent-sdk-python. The material comes in two parts. The first is a guided demo in `01-guided-demo/`, where one agent gains capabilities as attendees switch on toggles and run it again. The second is a set of breakouts in `02-breakouts/`, where attendees put together an agent for a use case they choose from tools and sub-agents that are already built. If you're attending and not maintaining the repo, the suggested starting point is running `./workshop check` and reading the README.